**Gateway pods and their two logs**

Gateway pods in a Kubernetes deployment of a Claude Enterprise MCP tunnel carry the label `app.kubernetes.io/component=gateway`. Two containers in them have logs to check. `tunnel-client` reveals whether Anthropic accepted the connect token, through `relay authenticated` lines. `mcp-proxy` records completed requests to your MCP servers as `request completed` lines. In `kubectl logs`, `-l` supplies the label and `-c` chooses the container.

```bash
kubectl -n mcp-tunnel get pods -l app.kubernetes.io/component=gateway
```